**Q: Our marketing lead saw "no obvious conflicts" in the memo from `/ip-legal:clearance` and says the name is safe. Is she right?**

She is reading too much into it. The trademark `clearance` skill in the IP Counsel plugin of Anthropic's anthropics/claude-for-legal repository warns that a "no obvious conflicts" result means only that the triage didn't find anything. It does not mean the mark is clear. The skill adds a concrete caution: "Clients have been sued over marks that passed a knockout search." A knockout search is a first pass, short of the full professional search that a clearance opinion requires. The skill's disclaimer says a registered trademark attorney evaluates before anyone adopts, files or invests in the mark.